**Q: What sits underneath Claude's security tool integrations? What data do they get?**

The Claude Compliance API powers them. Anthropic's May 21, 2026 announcement of Claude's security and compliance integrations said that all of the new integrations run on this API. It gives enterprise security and compliance teams programmatic access to two types of data. The first is conversation content, which comes from Claude Enterprise and includes chats, uploaded files and projects. The second is activity events, which come from both Claude Enterprise and the Claude Platform and include user logins, admin actions and configuration changes.